**How to deny a spend limit increase request with the Claude API**

A spend limit increase request is a record of someone in an organization asking for a higher spending limit. The Claude API's beta organization API lets you turn down a pending one with the Deny Spend Limit Increase Request endpoint.

1. Take the request's ID. It is a string, and it goes into the URL as the path parameter `spend_limit_increase_request_id`.

2. Decide whether the requester should get an email. Anthropic emails the requester about the denial unless `suppress_notification` is set. This optional boolean is the only parameter that the body accepts, so an empty JSON object leaves the email on.

3. Send a POST to `/v1/organizations/spend_limit_increase_requests/{spend_limit_increase_request_id}/deny`:

```bash
curl https://api.anthropic.com/v1/organizations/spend_limit_increase_requests/$SPEND_LIMIT_INCREASE_REQUEST_ID/deny \
    -H 'Content-Type: application/json' \
    -H 'anthropic-version: 2026-10-21' \
    -H "Authorization: Bearer $ANTHROPIC_API_KEY" \
    -d '{}'
```

The `anthropic-version` header is optional for this endpoint. The call above includes it with the value `2026-10-21`.

4. Read the response. A successful call returns a `BetaSpendLimitIncreaseRequest` object. Its `type` is `"spend_limit_increase_request"`, and `id` identifies the request. The `actor` field says who submitted it, and `created_at` holds a date-time. The remaining fields are `period`, `resolution`, `resolved_at`, `resolved_by`, `spend_summary` and `status`.

To deny the same request without an email going out, keep the URL and headers and replace the last line with `-d '{"suppress_notification": true}'`.